An aquarium-maintenance service has instructions that teach Claude to log water readings, and the developer needs a label for them. Her first attempt is `<tank>Claude pH_Log</tank>`.

On Claude Platform these instructions become an Agent Skill, and the label is the `name` field, which the YAML frontmatter of `SKILL.md` requires. Her attempt breaks four rules. XML tags cannot appear in `name`. The word `claude` is reserved, as is `anthropic`. Capital letters are out, because letters must be lowercase. The space and the underscore are also out, since only lowercase letters, numbers and hyphens are permitted. The whole value can be at most 64 characters long.

A version that satisfies every rule:

```yaml
---
name: logging-water-readings
description: Records aquarium water readings in the service log. Use when a technician reports test results.
---
```